**What a repeated attachment returns in Claude Tag**

The existing Bundle Target comes back when a client tries to attach a Claude Tag Bundle to a Slack workspace or channel where that same Bundle is attached already. A Bundle Target stands for one Bundle's attachment to one channel or workspace. This behavior belongs to the Attach Bundle endpoint of Anthropic's beta Claude Tag API, which is called as follows:

```
POST /v1/organizations/claude_tag/bundles/{bundle_id}/targets
```